**Step 0 of `reg-feed-watcher`: the coverage check**

Step 0 of the `reg-feed-watcher` skill (regulatory-legal plugin, anthropics/claude-for-legal) runs before any feed is pulled. Claude is told to compare the watchlist and feed configuration in CLAUDE.md against `references/source-catalog.md`. An obvious gap is flagged once at the top of the digest, with an offer to suggest additions and two ways to update: editing CLAUDE.md directly or running

```
/regulatory-legal:cold-start-interview --redo
```

The skill says not to nag about the same gap repeatedly. If the user explicitly chooses to skip a category, that choice is noted in CLAUDE.md so it sticks.